The Claude Tag API has a group called organizations with restricted changes, and its members can't add or update domain entries. A domain entry is a rule in a Bundle that allows or blocks Claude's network requests to the hosts it names. Organizations that store data outside the US are in this group, which includes others too. The restriction comes on top of the API's general availability: it is in beta and limited to Claude Enterprise organizations.